An elevator-servicing company's dispatch assistant spent a day attached to the parts warehouse's connection before the mix-up was corrected. Its certificate is still listed on the warehouse side, and the developer cannot tell whether removing it is safe.

For a Claude Enterprise MCP tunnel, a fingerprint comparison settles this. The developer prints the certificate authority (CA) fingerprint of the corrected dispatch install, then of every install on the wrong tunnel (the warehouse's), stopped ones included.

- **Another warehouse install prints the same fingerprint:** keep the dispatch install's CA on the warehouse tunnel.
- **None matches:** an Owner revokes the CA with that fingerprint on the warehouse tunnel's page.

The check matters because revoking a CA makes requests fail immediately on any install that still uses it. Recovery requires an Owner to add the CA again, or the CA to be replaced.